**An old script of ours sets DISABLE_BUG_COMMAND to turn off /bug in Claude Code. Has that been replaced, and what about /feedback and /share?**

`DISABLE_BUG_COMMAND` is the older name and Claude Code still accepts it; the current name is `DISABLE_FEEDBACK_COMMAND`. Setting it to `1` disables the `/feedback` command along with Claude-drafted feedback. It also disables `/bug` and `/share`, because those two report through the same path.

Before Claude Code v2.1.212, `/bug` and `/share` were aliases of `/feedback`, so the variable disabled that single command under every name. You therefore need only this one variable to cover all three commands:

```json
{
  "env": {
    "DISABLE_FEEDBACK_COMMAND": "1"
  }
}
```

That block belongs in a `settings.json` file.